**Billing agent model calls to a Google Cloud project**

To have a self-hosted Claude Managed Agents server make and bill its model calls in your Google Cloud project, name that project in `project_id` under `inference:` in the settings file. A `region` is mandatory too: use `global`, or an Agent Platform location such as `us-east5` where your models are offered. An ID mapping like `claude-haiku-4-5: claude-haiku-4-5@20251001` belongs under `model_id_overrides`. The line in that block that selects Claude Models on Google Cloud (Google managed) is `provider: vertex`.